**A conversation about upgrading from Opus 4.8 to Claude Opus 5 with prompt caching on**

*Ines:* Our classifier started writing cache entries after the model upgrade, and I didn't touch the caching code.

*Tomas:* How do you mark the prompt?

*Ines:* With a top-level `cache_control` of `{"type": "ephemeral"}` on `messages.create()`. The Claude API places the breakpoint on the last cacheable block automatically, and we never needed finer control. The prompt is about 700 tokens.

*Tomas:* That explains it. Every model has a minimum cacheable prefix. Opus 4.8 requires 1024 tokens, and Claude Opus 5 halves that to 512. Your prompt used to fall short, which produces no error, only `cache_creation_input_tokens: 0`.

*Ines:* So a later model always has a lower minimum?

*Tomas:* No. Opus 4, Opus 4.1, Sonnet 4, Sonnet 4.5, Sonnet 4.6 and Claude Sonnet 5 share the 1024 figure with Opus 4.8. Opus 4.5, Opus 4.6 and Haiku 4.5 need 4096, while Opus 4.7, Mythos Preview and Haiku 3.5 need 2048. A 3K-token prompt caches on Sonnet 4.6 and silently doesn't on Opus 4.6.

*Ines:* Which models join Opus 5 at 512?

*Tomas:* Claude Opus 5.5 and 5.6; Fable 5, 5.1 and 5.2; Mythos 5, 5.1 and 5.2; Sonnet 5.5 and 5.6; and Haiku 5.5. Check the prompt caching docs before you rely on their values.

*Ines:* If we move again, do reads cost the same?

*Tomas:* The read price differs by model. Most charge about 0.1× base input. Claude Opus 5.6 and Opus 5.5 charge 0.05× ($0.20/MTok), as do Sonnet 5.6 and Sonnet 5.5 ($0.10/MTok). The rate is 0.025× on Fable 5.2 and Mythos 5.2 ($0.20/MTok) and on Fable 5.1 and Mythos 5.1 ($0.25/MTok).